**`left_click`, `type`, `key`: a typical batch action**

`left_click`, `type` and `key` are member tools of the Claude API's browser use tool (`browser_toolset_20260801`) that can appear together in one assistant turn. A turn holding several member calls is a batch action. Your executor, the code that drives the browser, finishes the first call before starting the second, and continues down the list as given. Order matters because a later call usually builds on an earlier one: the text is meant for the field that was just clicked.